**Workflow runs and the 400 response**

An open workflow run, running or paused, causes an agent configuration update on a Claude Managed Agents (beta) session to return a 400 error. This holds even when the session's status is `idle`. Interrupting the session does not help, because an interrupt leaves the run open. Either send a `user.message` that asks the agent to stop its runs, or hold the update until every run has ended.